Prompts, model responses, and tool inputs and outputs in an Enterprise Admin Console deployment of Claude Desktop go to the organization's inference provider, and tool calls go to the connectors that the organization configures. Whether Anthropic stores this content depends on the provider. With Microsoft Foundry, Anthropic operates the Claude models and handles conversation data as an independent processor for Microsoft. With Claude Platform on AWS, and with Claude Models on Google Cloud (Anthropic managed), conversations are sent to Anthropic.